An open-ended or general-purpose job is not a reason to enable the web tools of a Claude Managed Agents agent; they stay off unless the described task needs the web. When a task does call for searching, flip that tool by name. Within `agent_toolset_20260401`, toolset defaults for `enabled` and `permission_policy` go in `default_config`, and named switches go in `configs`, shown here in TypeScript:

```typescript
{
  type: "agent_toolset_20260401",
  default_config: { enabled: true, permission_policy: { type: "auto" } },
  configs: [
    { name: "web_fetch", enabled: false },
    { name: "web_search", enabled: true },
  ],
}
```